The agent egress allowlist, set with `allowedEgressHosts` in Claude Desktop on third-party (3P), covers only part of a device's traffic. Web Fetch in the Claude tab and sandboxed shell commands pass through it and then go on to the corporate perimeter firewall. Other traffic isn't blocked by it and heads to the firewall directly. Examples are inference, hooks that run a command, unsandboxed shell commands, and Web Fetch in Code sessions. These are the main cases, not an exhaustive list.